To recognize an Anthropic API key at a later date, give it a label when creating it. The Claude Academy course "Building with the Claude API" suggests the label 'Anthropic Course' for the key used in its lessons. That text goes into the Name field of the Create key dialog in the Claude Console.